# Rollout Checklist: Slide Decks with Playable Video in Claude Desktop on 3P

A training team wants to build slide decks with embedded recordings in Claude Desktop on 3P (third-party mode) and has no need to create designs. The administrator sets these managed-configuration keys:

```json
{
  "artifactsEnabled": true,
  "artifactsSlidesEnabled": true,
  "artifactsDesignEnabled": false,
  "artifactsEmbeddedVideosEnabled": true
}
```

- [ ] **Confirm the version.** The first three keys exist since 4.16336.0. `artifactsEmbeddedVideosEnabled` ("Allow embedded videos in artifacts") exists since 20.3155.0.
- [ ] **Pair Artifacts with Slides.** `artifactsEnabled` alone only lets users open and change designs and decks. New decks also require `artifactsSlidesEnabled`.
- [ ] **Tell users what Design off means.** They cannot make new designs, but existing ones remain open to viewing and changing.
- [ ] **Know the video default.** Embedded video is on unless the key is `false`, so the explicit `true` only restates the usual default. Claude for Government reverses it: videos are off unless the key is `true`.
- [ ] **Use supported sites.** Artifacts can play videos from YouTube, Vimeo, Loom, and Google Drive.
- [ ] **Look for overrides.** Where Claude runs on people's computers, `disableNonessentialServices` turns videos off too, and an organization under HIPAA gets none.
- [ ] **Open the firewall.** Each player loads straight from its own site, so the network has to allow these four hosts and the hosts that serve their videos:

```text
www.youtube-nocookie.com
player.vimeo.com
www.loom.com
drive.google.com
```

If `artifactsEmbeddedVideosEnabled` is later set to `false`, a slide links to the video instead of playing it.